**Why a setting pasted into the console's JSON may do nothing**

The JSON on the Enterprise Admin Console's **Claude Code** page accepts only a defined list of settings, and Claude Code disregards every entry outside that list. Copying a whole `managed-settings.json` into it therefore doesn't preserve everything. Three settings in particular have no home anywhere in the console: `requiredMinimumVersion`, `cleanupPeriodDays`, and `allowedProviders`. Administrators who rely on them should spot them before removing managed settings from developers' computers, and keep them there in managed settings beside the console.